An event-ticketing team sees **Include your connectors** while publishing its OAuth app in the Claude Console. Its Claude sign-in button is still hidden behind a tester cookie, and the next release is weeks away.

The team should hold off unless it can reveal the button on time. In signing in with Claude, a Beta Service, including connectors lets Anthropic turn on the **Continue with Claude** sign-up dialog box as soon as it approves the app. People who sign up that way need the button to sign in again, so it must be shown to everyone once the app's status is **Active**.

Two more steps surround the submission. Beforehand, test each connector on its claude.ai test page. Afterward, check each one's **Sign-up with Claude** status, since Anthropic can approve the app without approving a connector.